**Is it safe to keep only the summary and the last three messages?**

*After threshold compaction on the Claude Messages API, I rebuild my list as the `compaction` block plus the three newest messages. We just added async tools. Any traps?*

Two, and you should test for both at every compaction before replacing the list. First, was an async call running at the block, meaning its latest earlier `tool_result` has `status: "running"`? Second, does any of the three messages hold a `tool_result` whose call appears earlier than those three? If either answer is yes, the calls depend on the original messages. Leave your list intact, append the response, and continue the request. With this beta feature (`compact_20260112` edit), detect compaction by finding the block in the response, not by reading `stop_reason`.